**Reference: the nine groups of the commercial-legal practice profile**

The commercial-legal (Commercial Counsel) plugin in Anthropic's claude-for-legal repository keeps a team's contract habits in a practice profile. When a user runs `/commercial-legal:customize`, the skill directs Claude to lay that profile out in nine groups and to summarize each current value in one line.

| Group | What it holds |
|---|---|
| Company / who you are | Name, industry, jurisdictions, stage, practice setting, and sales-side vs. purchasing-side orientation |
| Risk posture | Conservative, middle or aggressive, and what each means for fallback positions and escalation triggers |
| People | The escalation chain, plus approvers by dollar threshold and by clause type |
| Playbook positions | Liability caps, indemnity scope, IP ownership, data protection, termination, auto-renewal and price escalation, with the fallbacks for each |
| NDA triage preferences | What green, yellow and red look like for inbound NDAs |
| Review preferences | Redline style, explanation depth, and whether a stakeholder summary is produced by default |
| House style | Document format, signature block, renewal-alert channel and deviation-log format |
| Workflow | Matter workspace paths, intake path and renewal watcher cadence |
| Integrations | Status of Ironclad, DocuSign, Slack and document storage, plus fallbacks |

The table helps place a request. The team's stance on auto-renewal is one of the substantive contract positions, so it belongs under Playbook positions. The channel that receives renewal alerts is a House style setting, while the cadence of the renewal watcher sits under Workflow. An approver tied to a dollar threshold is recorded under People, and the choice among conservative, middle and aggressive is the Risk posture.